Nobody on Daniel's construction planning team can remember where they agreed to move the delivery date. It might have been in a group chat, a channel post or a meeting, and scrolling back has not turned it up.

The Microsoft 365 connector for Claude covers all three places. Announced by Anthropic on October 16, 2025, it lets Claude search Microsoft Teams chat conversations, channel discussions and meeting summaries. Anthropic gives three uses for this search: surfacing decisions, tracking project updates and understanding what a team has been discussing. Daniel's problem is the first of these, so he can ask Claude what was decided about the delivery date and have it search Teams. The connector must be enabled by an administrator for his organization, after which Daniel authenticates with his account.